**Q: I assumed a prompt function in a Python MCP server just returns a string of text. Why does the example I'm looking at return a list?**

The pattern for a Model Context Protocol (MCP) prompt, a server-defined instruction template, is to return a list of messages, annotated as `list[base.Message]`. Those messages can be sent directly to Claude. A simple prompt wraps its text in one user message:

```python
def format_document(
    doc_id: str = Field(description="Id of the document to format")
) -> list[base.Message]:
    prompt = f"Reformat this document with markdown syntax: {doc_id}"
    return [
        base.UserMessage(prompt)
    ]
```

The list matters once a prompt gets more complex, because it lets you include multiple user and assistant messages when you need them. The `base` module comes from `from mcp.server.fastmcp.prompts import base`.